The environment variable `ANTHROPIC_API_KEY` holds the Developer API key for two Claude tools: the SDK and the CLI both look for a key there. A Developer API key is a secret that you create in the Claude Console. With the variable set, a Python program constructs its client with no key argument at all:

```python
client = Anthropic()  # reads ANTHROPIC_API_KEY
```